When an organization wants to get rid of a telemetry destination (a target that receives spans from the Claude API), a single request removes both the destination and the workspace list attached to it. That request uses the HTTP method DELETE on the path `/v1/organizations/telemetry_destinations/{destination_id}`. In the Claude API this operation is called Delete a Telemetry Destination.